**How `description` shapes generated code**

`description` in a Claude API tool definition influences how well a supported model such as `claude-opus-5-6` handles the tool's response in programmatic tool calling (`code_execution_20260120` or later), where its code calls your tools. More detail about the output format and schema leads to better handling. If the text states that the tool returns JSON, the model tries to deserialize and process it in Python:

```python
import json

rows = json.loads(await query_database({'sql': '<sql>'}))
top_customers = sorted(rows, key=lambda x: x['revenue'], reverse=True)[:5]
```